Kenji, a mobile developer, keeps hitting a startup timeout in VS Code and wants to file a bug. His draft contains only a screenshot of the error, which tells a maintainer little about where the launch got stuck.

The Claude Code VS Code extension records how far Claude Code got before the extension stopped it for not reporting ready in time. Kenji can open that record in two ways: click **Show logs** under the conversation's error, or run **Claude Code: Show Logs** from the Command Palette. On extension versions before v2.1.334, the link under the error is labeled **View output logs**. In the logs he should find the line containing `Subprocess initialization` and copy the entries around it into his report at https://github.com/anthropics/claude-code/issues.